**Prompt review: asking Claude for a theory of change**

*Submitted prompt:* "We run a tutoring program for middle schoolers to raise reading levels. Draw my theory of change."

*What works.* The request suits Claude. In chat, Claude can draw a nonprofit program's theory of change, meaning its causal chain, as connected boxes leading from inputs through outcomes to impact, and it can make each arrow clickable so that the assumption behind the link appears. The first sentence also covers who is served, what the program does and the outcome it aims for.

*What to change.* The second sentence asks only for a drawing. A bare "draw my theory of change" tends to yield the boxes as a static diagram, without any stress-test. That is the less useful half of the exercise. A team that knows what its program does can usually fill in logic model boxes easily. The arrows carry the assumptions that seldom get written down, and clicking through them is often when a team first sees those assumptions in plain words.

*Revised prompt:* "We run a tutoring program for middle schoolers to raise reading levels. Show me our theory of change with arrows I can click to see the assumption under each. Where are the weak links?"

The closing question is the important addition. Asking where the weak links are directs Claude to the arrows, and it is what produces clickable links with assumptions beneath them.

*Reuse.* The same question carries over beyond nonprofit work. It can be put to Claude about a policy argument, a product strategy, or any chain of cause and effect in which the steps sound right but nobody has pushed on them yet.